**I assumed a desktop automation server like Windows-MCP needs a vision model or something fine-tuned for screens. Is that so?**

No, according to its Claude marketplace listing. Windows-MCP, the open-source MCP server that connects large language models (LLMs) to the Windows operating system, has a feature titled "Use Any LLM (Vision Optional)". The listing states that the project does not depend on traditional computer vision techniques, and that it does not depend on fine-tuned models either. It says Windows-MCP works with any LLM, so vision is an option and not a requirement. The benefit the listing claims for this design is lower complexity and shorter setup time.